A homework-help service on Claude Sonnet 5.5 sometimes alters old turns. Its on-call developer wants such requests to end one predictable way, because this model may reject them or accept them silently.

The cause is the prefix check, which fails when content before a thinking block has changed. Append-only code (turns returned unmodified, fixed `system` and `tools`, updates added last) doesn't cause failures. Alternatively, the beta setting `prefix_mismatch_behavior` at `"error"` on every request makes each failure a 400 to catch. In Python:

```python
response = client.beta.messages.create(
    model="claude-sonnet-5-5",
    max_tokens=16000,
    thinking={
        "type": "adaptive",
        "block_binding": {"prefix_mismatch_behavior": "error"},
    },
    messages=messages,
    betas=["thinking-binding-controls-2026-08-01"],
)
```

With thinking off (`"disabled"` or `"between_tools"`), sending the setting is itself a 400 error. If it stays unset, the code has two jobs: catch the 400, and watch for failing thinking that reached Claude with no error.